To have Claude's sidebar draw on another document or an email, paste the text in or attach a file. The sidebar sees the open file and the current selection, plus content from enabled connectors, but not the user's mail, calendar, or remaining Drive files. Access widens if the Sheets permission for native Google charts is granted by the user or an admin: from Docs, Sheets, and Slides alike, Claude may then read, alter, and delete every spreadsheet that user can open. These boundaries apply to Claude for Google Workspace, currently in beta.